**One of our existing workspaces is on Legacy Zero Data Retention. If I give it a bucket under EFS, does Anthropic hold extra data until the switch finishes?**

On Claude Platform, no. Normally, while a workspace's move to a customer-owned bucket under Enterprise Frontier Safeguards (EFS, in beta) is still taking effect, its Sealed Safety Data might go to Anthropic-managed storage. Your case is the exception: for an existing workspace on Legacy Zero Data Retention (ZDR) that gets its first bucket, Anthropic retains no more of the workspace's data than it does on Legacy ZDR until the change takes effect.

Check the conditions before relying on this. It applies on Claude Platform, to a workspace that already exists on Legacy ZDR, and to that workspace's first bucket.